**What Linked billing requires after an app is deleted**

Linked billing, part of the Claude Platform OAuth beta, can be offered again after a deletion only through a newly created app. That app has a different client ID and begins in testing, where only its named test users can link. Each customer has to link it afresh. The spend caps (monthly limits on what the app can bill a customer) that were set on the deleted app don't transfer to the new one.